**Callers and their credentials on Claude Platform on AWS**

Different kinds of caller prove their identity to Claude Platform on AWS in different ways. The platform is operated by Anthropic and uses AWS IAM for access control.

An ordinary application uses SigV4, the AWS request-signing scheme. The SDK client resolves AWS credentials itself and signs every request with them.

A browser or a simple script may find signing impractical. For those cases the platform accepts a short-term API key, created with the token-generator package for the language in use and handed to the client as `api_key`. In Python:

```python
from anthropic import AnthropicAWS

# AWS_REGION and ANTHROPIC_AWS_WORKSPACE_ID are still required
client = AnthropicAWS(api_key="...")
```

The key's lifetime is the smallest of three quantities: the requested duration, the time until the underlying credential expires, and 12 hours. A key requested for 10 hours from a credential with 2 hours left lasts 2 hours. A key requested for 24 hours never exceeds 12.

A worker for a self-hosted Managed Agents environment has its own rule. It authenticates with IAM/SigV4 or with an API key from the AWS Console, plus the `AnthropicSelfHostedEnvironmentAccess` managed policy. Console-generated environment keys are not accepted by the AWS endpoint.

One more time limit is easy to confuse with the 12-hour cap. A Managed Agents session may run autonomously, receiving no user events, for no more than 6 hours before it needs reauthentication. The 12 hours bound a key, and the 6 hours bound a session's unattended running. They are separate limits.